Pods at a drone-survey company already prove who they are to HashiCorp Vault with their service accounts. The team wants the self-hosted Claude Managed Agents server that runs its flight-log agents to log in the same way.

The `kubernetes` login method does this, under `secret_store.type: hashicorp_vault`. It requires `secret_store.kubernetes.role` (`CMA_SECRET_STORE__KUBERNETES__ROLE`), the Vault role that the server logs in as. Bind that role to the server's service account.

```yaml
secret_store:
  type: hashicorp_vault
  prefix: flightlogs/
  address: https://vault.example.com
  kubernetes:
    role: survey-agents
```

Two defaults cover the rest. `secret_store.kubernetes.mount_path`, where Vault mounts this login method, is `kubernetes`. `secret_store.kubernetes.service_account_token_file` is `/var/run/secrets/kubernetes.io/serviceaccount/token`, the token that the server presents at each login. Only one login method can be set, so `token_file` and `approle` stay out.